Whether to resend after a failed research turn depends on which failure occurred in the Chat SDK × Claude Managed Agents quickstart. Repeated model or sandbox errors are transient and sending again is correct; model overload is the common cause, the server log's `session.error` lines identify it, and the chat shows `Research run stopped early (retries_exhausted)`. A dropped Anthropic event stream is different: a resend would queue a duplicate research run, so the user waits for the turn to finish and reopens the chat from the sidebar. That case reads "I lost my connection mid-research, but the work continues on the server".